**Settling a debate: did Claude Haiku 3.5 accept images from day one on the API? And did it launch together with the upgraded Sonnet 3.5?**

No on both counts. The upgraded Claude Sonnet 3.5 became available on the Claude API on October 22, 2024, and the same release added Anthropic-defined computer use tools for use with that new model. Claude Haiku 3.5 followed about two weeks later, on November 4, 2024, and it arrived on the Claude API as a text-only model. Image analysis came to Claude Haiku 3.5 afterward, when Anthropic added vision support on February 24, 2025. Anyone who remembers it handling images is thinking of the period after that update.